When the office manager of a plumbing company retired, she left no notes. Her replacement, Ben, opens GoHighLevel and sees automations with cryptic names. He needs to know what exists and what the one called "Follow 2" does to customers.

The explain-automations skill in Workflow Builder for GoHighLevel, a Claude marketplace plugin, handles both questions. Its listing says the skill lists the workflows and automations in a GoHighLevel location and explains in plain words, step by step, what one of them does. It is meant for use when someone asks what automations or workflows they have. Ben can first ask for the list, then pick "Follow 2" and ask for the explanation. Looking for mistakes in that workflow is a different job, which the plugin assigns to audit-automation.